**Pre-launch checklist drawn from the Claude Managed Agents cookbooks**

Claude Managed Agents is Anthropic's hosted runtime in which agents run in sessions. Each item below names a production control and the notebook in anthropics/claude-cookbooks that teaches it.

- [ ] **Tools and credentials.** `CMA_operate_in_production.ipynb` sets up MCP toolsets and vaults for per-end-user credentials, and goes through the resource lifecycle CRUD verbs.
- [ ] **Webhooks.** That notebook also gives patterns for `session.status_idled` and `session.budget_reached`, so human-in-the-loop handling and cost supervision need no long-lived connection.
- [ ] **Inference geography.** The production notebook includes `inference_geo` pinning for residency, and `CMA_pin_inference_geo.ipynb` is devoted to it. The pin is `model.inference_geo` on the agent definition. The notebook explains where the pin is enforced, how it interacts with the workspace policy `allowed_inference_geos`, and how `agent_with_overrides` changes the geography for one session.
- [ ] **Spend ceiling.** `CMA_cap_session_spend.ipynb` sets `budget` on `sessions.create` as an enforced limit for one session. Check the unit: the amount is in cents, which makes "500" a $5 cap. Spending is visible in `session.usage` snapshot events and `usage.list_cost`, `budget_reached` is the pause, and `sessions.update` raises, lowers or removes the cap.
- [ ] **Rollback path.** `CMA_prompt_versioning_and_rollback.ipynb` rehearses a bad release using server-side prompt versions. After v1 is evaluated on a labelled test set and v2 is shipped, a regression turns up, and the remedy is to pin sessions to version 1. The API pieces are `agents.update` and version pinning on `sessions.create`, and the notebook discusses where the review gate moves once prompts are not code.